**`Last-Event-ID` in MCP Streamable HTTP**

`Last-Event-ID` is the mechanism associated with resumable Server-Sent Events (SSE) streams. The Streamable HTTP transport of the Model Context Protocol (MCP) does not support it in revision 2026-07-28. The transport still uses SSE streams, both for responses scoped to a single request and for the long-lived `subscriptions/listen` response, but resuming them by way of `Last-Event-ID` is not part of this revision.